`dotnet add package Anthropic` adds the `Anthropic` NuGet package to a .NET project. At version 10 or later, that package is Anthropic's official C# SDK for the Claude API.

```bash
dotnet add package Anthropic
```

The same package name has an older history. Releases numbered 3.X and below were published for the community-built tryAGI SDK, so a project pinned to one of those versions is running the tryAGI client and not the official SDK.